The Denodo MCP Connector attaches Claude Desktop to a Denodo MCP Server that is already running, and through it to Denodo Virtual DataPort databases. The extension sets a version condition on that server: it must be v9, build 20260317 or later. The server also has to be running and accessible.